Anthropic's 2026 Agentic Coding Trends Report argues that engineers are becoming more "full-stack" in their capabilities rather than being replaced, even as agents handle more implementation work. It cites Anthropic research showing that engineers can now work effectively across frontend, backend, databases and infrastructure, including areas where they may previously have lacked expertise. The reason the report gives is that AI fills in knowledge gaps while humans provide oversight and direction.